Lucía, a freelance web developer, lets an agent edit anything in her project folder. She worries that it might slip a line into a shell startup file or plant a script that git runs on the next commit.

Anthropic Sandbox Runtime (srt) handles this with mandatory deny paths: certain sensitive files and directories are always blocked from writes, even when they lie inside an allowed write path. They serve as defense-in-depth against sandbox escapes and configuration tampering, and she does not need to list them in `denyWrite`.

Even with `allowWrite: ["."]`, both of these attempts fail:

```bash
$ srt 'echo "malicious" >> .bashrc'
/bin/bash: .bashrc: Operation not permitted

$ srt 'echo "bad" > .git/hooks/pre-commit'
/bin/bash: .git/hooks/pre-commit: Operation not permitted
```